**Porting tool redefinition to Microsoft Foundry**

A team whose Claude API agent rewrites tool definitions between turns is moving to Microsoft Foundry and asks whether the capability comes along. It does, and the same is true for Claude Platform on AWS and for Claude Models on Google Cloud (Anthropic managed). Those three and the Claude API are the four platforms that accept a replacement definition mid-conversation. The feature is in beta: a `tool_addition` block containing a `tool_definition`, sent with the header `inline-tools-2026-09-15`.